A sales engineer has a two-day visit booked with a large prospect whose leaders can describe their idea but have never seen it working. How much can be shown before everyone leaves? Jaclyn Rice Nelson, CEO of Tribe AI, described such a visit in Anthropic's case study. A Fortune 100 retailer, a global consumer brand, came to Anthropic with a high-priority, customer-facing flagship use case backed by senior leadership. Tribe met with Anthropic's sales team and went to a two-day on-site. The first day went deep into requirements. Overnight, Tribe used Claude to build a fully functioning prototype, which Nelson said was exactly what the customer had imagined. The idea was no longer theoretical, she said, and the project kicked off within two months of the first conversation.